Forty support agents at a furniture retailer use a help-desk tool that drafts replies with Claude, and the retailer pays for that usage. Every such request carries the retailer's single profile ID, so the individual agent is no longer visible. The developer considers attaching each agent's email address.

Linked billing, the Claude API beta feature that charges requests to a customer's Claude organization, requires the customer's linked user profile ID on customer-paid requests. To also tell Anthropic which person a request comes from, put an opaque ID for that person in `metadata.user_id`. An opaque ID is an identifier that doesn't itself reveal who the person is. The field never holds a name, email address, or phone number, so the email idea is out.

Each billed request then carries the retailer's profile ID, which identifies the customer who pays, and the agent's opaque ID in `metadata.user_id`.